**What a good on-call handoff prompt does in Claude Cowork**

A good on-call handoff prompt for Claude Cowork does three things. It names every source, meaning pages, customer-support (CS) escalations and deploys, so nothing falls between systems. It specifies the fields for each item, namely status, cause and what to watch, so the brief comes back already shaped for triage. It also says where the output goes: the folder keeps the record, and a post in #oncall means the next engineer actually sees it.